Finding data without navigating the Epiq Access platform is one of the stated purposes of a plugin on the Claude marketplace. A user asks a question in natural language, such as "Show me my dashboards." According to the listing, this lets data be identified quickly, and the link to project metrics and support request metrics is meant to enhance decision-making. The plugin that makes these claims is Epiq Access.